**What happens after I tell Claude Code to run the single-agent-loop skill?**

The skill, from Anthropic's single agent loop kit, audits first. It then stops and shows a verdict for each subagent: fold it into a skill and tools in the main agent, merge it with another subagent, call it as a tool, or keep it. You correct any verdict it got wrong. After that it works through the plan one change at a time. Every change receives its own eval run and its own comparison, and the decision about whether a change stays is yours.